**Mid-conversation system messages create no cache entry**

A mid-conversation system message is a `role: "system"` entry appended inside `messages` in the Claude Messages API, on supported models such as Claude Opus 5.6. It adds an instruction while leaving the earlier prefix unchanged, but it writes nothing to the prompt cache by itself. Caching happens only when the request includes `cache_control`, either as the top-level automatic caching field or as an explicit breakpoint on a content block:

```json
{ "type": "text", "text": "Here is the project brief.", "cache_control": { "type": "ephemeral" } }
```

With neither form present, there are no cache savings for the system message to preserve.